An IT administrator at a logistics firm tracks her organization's administrative keys in a hand-kept spreadsheet. She wants a Python script that lists them, separates them from ordinary keys and removes old ones.

The Anthropic Python SDK covers part of that plan. Version 2.21.0 (2026-12-14) added listing Admin API keys, along with reading, updating and deleting them. It also added a `key_type` field and let the API key list be filtered by type and by principal. Those additions can replace the spreadsheet for listing and sorting.

The removal step is the exception. One week later, version 2.24.0 (2026-12-21) removed the endpoint that deletes Admin API keys. Her script can be built on listing, filtering, reading and updating, but it should not depend on the delete endpoint that appeared in 2.21.0.